The advisor, a model consulted mid-turn for strategic guidance, exists on two Claude Platform surfaces. On the Messages API it is a server tool, `advisor_20260301`. In Claude Managed Agents (beta) it is the `advisor` member of an agent's `multiagent` block. The Managed Agents form differs from the tool in configuration, since it has no `max_uses`, `max_tokens` or `caching` fields, and in delivery, since its advice comes through thread events instead of `advisor_tool_result` blocks.